# Comparing the two webhooks of the Slack × Claude Managed Agents bridge

The bridge in `managed-agents/slack` of Anthropic's claude-quickstarts repository listens to two senders. They share one trait, which is that neither delivers the agent's output, and differ in most others.

| | Slack → bridge | Anthropic → bridge |
|---|---|---|
| Path | `/slack/events` | `/managed-agents/webhook` |
| Trigger | An @mention | A session going idle (`session.status_idled`) |
| Payload | `channel`, `ts`, `thread_ts`, `user`, `text` | `{type, id}` |
| A known trap | The URL won't save unless the bridge is up | Events arrive for every session in the workspace |

Slack's payload describes the message itself, while Anthropic's is deliberately minimal. The quickstart describes the latter as "a doorbell, not a delivery": the signal is pushed and the data is pulled. Two follow-up calls do the pulling, `sessions.retrieve(id)` for metadata and `sessions.events.list(id)` for output.

The order of those calls is fixed by the Anthropic trap. In a workspace shared with other agents, scripts or teammates, all of their idle events reach the endpoint too. The handler retrieves the session first, looks for the `slack_channel` metadata key, and returns 204 when it is absent. Listing events before that check lets unrelated sessions throw 404 further into the handler.

Slack's trap appears at setup. Saving the Request URL on the Event Subscriptions page triggers an immediate `url_verification` POST, and if no server answers through the tunnel, Slack shows "Your URL didn't respond" and discards the change. Running `bun run dev` first and pasting the URL second avoids it.